**Voice calls in Claude Code: plans and surfaces**

Voice calls, in which Claude answers out loud and passes your requests to a Claude Code session, are in public beta on four plans: Pro, Max, Ultra, and Team. You start one with the **Talk to Claude** button when it shows in the prompt box of Claude Desktop's Code tab. The same button starts a call in a cloud session at claude.ai/code as well, provided it appears there.